**Unknown CA on our Claude Enterprise MCP tunnel's page. Nobody claims it. Revoke and move on?**

Not quite. Work with an Owner and follow the "Revoke an unused certificate" procedure. That procedure begins by ruling out an innocent cause: the entry may be an old certificate authority (CA) that one of your installs still serves. If the check explains the CA, you have your answer. If the CA remains unexplained afterward, also follow the response for a compromised MCP tunnel. This applies even when the Owner has already revoked the CA, so revocation doesn't close the matter. Notifying your Anthropic account team of a suspected compromise is also your organization's responsibility.